`status`, found at `programs.efs.features.data_retention_exemption.status` on a Claude API user profile, is the field that a platform routes by when its customers (end customers) apply to Anthropic for zero data retention (ZDR) on Covered Models. With the value `active`, the platform sends that end customer's requests through its workspace with ZDR. If the end customer also serves Claude to its own customers, ZDR extends only to its internal use. Every other value, and a status that is absent altogether, keeps the requests in the workspace with 30-day retention.